**All Bedrock calls through Claude apps gateway return 502**

Inside a container, credentials from EC2 instance metadata are blocked by the IMDSv2 hop limit, which defaults to 1. Claude apps gateway on AWS runs into this in two setups: an EKS pod whose service account has no IAM role through IRSA, and an ECS task on the EC2 launch type that has no task role. Each Amazon Bedrock request then fails with 502. Deployments on Fargate task roles or IRSA never read instance metadata, which is why those are the recommended choices. The log line that identifies the problem is `Could not load credentials from any providers`.